Headcount is not what drives the cost of having Claude work in Slack; the amount of usage does. To see how much each channel has spent, open the usage settings in the admin console, where a per-channel breakdown appears and where Primary Owners and Owners manage spend. This consumption-based model applies to Claude Tag, which is offered in beta to Team and Enterprise organizations.